**Thread helper calls that fail early**

A call to the SDK thread helper, the wrapper for Claude's beta message threads, can fail before any response begins; an API error is one example. The helper doesn't hold that call's messages for a later attempt. It drops them, and the application is responsible for sending them again. This differs from a stream that breaks midway, where the helper keeps the finished blocks and the text that arrived.